When a user's notes leave gaps, Claude can fill them in while it creates a team doc from those notes. To make this possible, the user adds connectors, with Slack and Google Drive being two examples. The doc Claude produces is an artifact that opens next to the conversation, and the kinds of artifacts available depend on the user's plan.